`EnvironmentWorker`, the SDK's worker for self-hosted Claude Managed Agents (beta), installs no signal handlers. How you cancel it depends on where it runs. As a standalone process, it needs a signal handler of yours that cancels it on SIGTERM and SIGINT. Embedded in a webhook server, it should be canceled from the shutdown hook the server already has, and it must not take over the server's signals. Cancellation is what lets the worker shut its session down before exiting.